Nervous about false alarms, a developer at a toy company added a "log only" flag, a random sampler and a hard-coded list of exempt names to her prompt checker before switching it on for all staff.

Inference hooks for Claude Enterprise include rollout controls for these three jobs. Shadow mode observes the verdicts of the AI security server (the company's HTTPS allow-or-deny service) on live traffic without acting on them, so nobody has to be blocked on day one. A rollout percentage inspects a chosen fraction of requests. Exclusions exempt members by role, under a strict condition: a member is exempt only when set to **Custom roles** and assigned a chosen role. For her exempt list to carry over, those people need both. An Owner or Primary owner configures these controls, because only those roles hold `organization:manage` in claude.ai.